**Q: Apart from the tools that fetch or change individual letters, what does LZ Virtual Mail give Claude for looking at my account and mailbox as a whole?**

For account, mailbox and reference information, LZ Virtual Mail lists three `get_` tools, four `list_` tools and `ping`. The `get_` tools are `get_current_user`, `get_inbox_overview` and `get_field_reference`. The `list_` tools are `list_inboxes`, `list_folders`, `list_recipients` and `list_tags`. LZ Virtual Mail is the Claude Marketplace listing for LegalZoom Virtual Mail, which digitizes business and personal postal mail, so the inboxes, folders, recipients and tags named here relate to that mail. A LegalZoom Virtual Mail account is required.